Agents that write and test code need somewhere safe to execute it, and Vercel provides that place for one company building on Claude. The company's purpose is to validate AI-generated code, giving engineering teams control over what ships. Anthropic profiled this company, CodeRabbit, on September 23, 2026, alongside other customers buying partner tools through Claude Marketplace.